**In Anthropic's sample ticket-classifier prompt, I assumed the model names the category first and justifies it afterward. Correct?**

It runs the other way. The improved customer-support-ticket prompt on Anthropic's AI agents solutions page asks for reasoning before the answer. A `<classification_analysis>` section comes first. In it the model quotes the most relevant parts of the ticket, notes how each category relates, gives arguments for and against each category, and ranks the top 3 most likely categories. The decision follows in this block:

```
<classification>
<category>Your chosen category goes here</category>
<reasoning>A concise summary of your reasoning for choosing this category</reasoning>
</classification>
```

The `<reasoning>` tag inside the final block holds only a concise summary, since the full analysis has already been written.